A sales engineer at a software company spends much of her week answering long vendor questionnaires, and she has started doing her writing in Claude. She wants Claude to see the questionnaires her team is actually working on, along with the answers they have stored.

The AutoRFP.ai connector is meant for this. Its listing in the Claude marketplace describes AutoRFP.ai as AI RFP software with source-grounded answers. The connector brings a user's live RFP, DDQ (due diligence questionnaire) and security questionnaire projects into Claude, together with the AI library. One condition applies before she adds it: the connector requires an AutoRFP.ai account. With an account in place, she can use the "Add to Claude" link on the listing.